**Rewriting a tool's arguments or result from a hook**

Beyond allowing or blocking, three Claude Code hook events can change content. Replacing a tool's result after it runs is done by `PostToolUse` with `updatedToolOutput`, which is subject to limits in a Cowork cloud session. Replacing arguments uses `updatedInput`, and its location depends on the event. `PermissionRequest` nests it within the `decision` object, while `PreToolUse` places it one level under `hookSpecificOutput`:

```json
{
  "hookSpecificOutput": {
    "hookEventName": "PreToolUse",
    "updatedInput": { "command": "npm run lint" }
  }
}
```